**Q: I have a /deploy command and people keep mistyping the environment name. How can the command catch that?**

Check the argument with inline bash, which is a shell command written in backticks after an exclamation mark. The command-development skill of the plugin-dev plugin (anthropics/claude-plugins-official) shows this argument validation pattern for Claude Code slash commands:

```markdown
---
description: Deploy with validation
argument-hint: [environment]
---

Validate environment: !`echo "$1" | grep -E "^(dev|staging|prod)$" || echo "INVALID"`

If $1 is valid environment:
Deploy to $1
Otherwise:
Explain valid environments: dev, staging, prod
Show usage: /deploy [environment]
```

`$1` holds the first argument. The check echoes `INVALID` when the value is not `dev`, `staging` or `prod`. With a valid value the example proceeds to deploy; otherwise it explains the valid environments and shows the usage `/deploy [environment]`.